# Decision guide: when a `/math-proof:siege` run continues and when it stops

The `/math-proof:siege` skill of the math-proof plugin runs for hours, launching judge sub-agents that plan each round and worker sub-agents that answer the round's queries in a batch called a wave. The skill tells Claude that no user will answer during the session. Claude is therefore instructed never to end its turn asking how to proceed, never to wait for confirmation, and never to quit early merely because something went wrong. It keeps going until the protocol is finished or one of the skill's rules calls a halt.

**A sub-agent returned an error, an interrupted result or an empty reply.** Record it in `index.md` or `state.md` and continue. The skill regards one lost worker as normal.

**A judge step came back errored or interrupted.** Relaunch it once, immediately.

**The same judge step failed twice in a row**, by erroring out or by writing none of its files. Stop and report where things stand.

**A round's wave ended thin.** After the wave's single re-run, add the answered and partial counts on the last TOTAL line, the one the bookkeeping script printed over all the wave's queries. If the sum is below the FLOOR number that the script gave with its WAVE verdict, stop: something systematic is wrong, and further judge steps would be spent on nothing. The judge's screening verdicts do not count against the floor, and the extra-query and commit waves have none.

**Stopping under FLOOR.** Tell the user three things: the likeliest cause is a usage limit or an outage that cut the workers off; the run's files are intact; and once the cause has cleared, the same `/math-proof:siege` line given in the same directory resumes the run.